**Design note: task budgets and compaction in a long-running Claude agent**

*Context.* Our agent runs on `claude-opus-5-6` through the Claude API and makes many tool calls before it reports to a person. We want it to manage its token spend over long tasks and to end with a summary of findings or a progress report rather than stop mid-action. That matches the purpose of task budgets, a beta feature enabled by the header `task-budgets-2026-03-13`.

*Mechanism.* We state a token total that takes in thinking, tool calls, tool results and output. The model gets a running countdown, treats it as advisory, and uses it to decide what to do first and when to wrap up. The budget's scope is one agentic turn: the work that follows a single user message with no tool results, across however many requests that takes.

*Interaction with server-side compaction.* Compaction summarizes conversation content, and three rules apply to it:

1. A compaction in the middle of a turn is not a reset. Whatever the turn spent beforehand is still charged to its budget.
2. Tokens from before the turn are left out, even when a compaction at the turn's start summarizes them.
3. Today, rule 2 holds only for the budget carried across a server-side compaction. History from earlier turns continues to count while it stays in the context.

*Consequences.* We size the total for a whole turn, including work done before any mid-turn compaction. Because responses do not report the countdown, our spend records come from summing token usage over the loop's requests.